If no existing plugin covers a team's workflow in Claude Cowork, the team can assemble a folder of its own. Into it can go Markdown skill files holding instructions, slash commands, and a manifest that lists any MCP servers relied on. Subagents can be included too, for specialized tasks needing their own context and tool permissions. That folder is the team's own Claude Cowork plugin.